**Don't call the API if the generator crashed**

When a script builds the request body, two things should hold before Anthropic's `ant` CLI runs: the script has finished, and it succeeded. Capturing the output in a variable ensures the first, and chaining with `&&` ensures the second. A bash or zsh here-string then delivers the text:

```sh
body=$(python3 gen.py) && ant ... <<<"$body"
```

This capture-first form has one limit. It doesn't suit a body with a secret in a required field, since the here-string may be written to a temp file.